`SDKAssistantMessage` in the TypeScript Claude Agent SDK wraps the Claude API message, which puts content blocks one level down at `message.message.content`. The Python Claude Agent SDK has a different message structure and exposes the blocks directly at `message.content`. Code that scans for `tool_use` blocks has to use the path for its language.

```python
for block in message.content:
    print(block)
```

```typescript
const msg = message as any;
for (const block of msg.message?.content ?? []) {
  console.log(block.type);
}
```